Using a client SDK removes most header work on the Claude API, since authentication, version and content-type headers are sent automatically. One header stays in the developer's hands. If the Developer API key is scoped to the organization, the request must name the workspace it runs in by ID, such as `wrkspc_01AbCdEfGhJkLmNpQrStUvWx`. The developer supplies that ID in the `anthropic-workspace-id` header:

```http
anthropic-workspace-id: wrkspc_01AbCdEfGhJkLmNpQrStUvWx
```